A sales notification service has obtained a fresh Slack token for a customer, and the stored one is now out of date. The developer copied his "add credential" code, which puts the container's ID first, and wonders whether replacing the token uses the same argument order.

It does not. In the Ruby SDK for Claude Managed Agents (beta), a credential in a vault (the container for MCP server credentials) is rotated with `client.beta.vaults.credentials.update`. Here the positional argument is the credential ID, and the vault ID moves to the keyword `vault_id:`. With `credentials.create`, the vault ID comes first.

```ruby
client.beta.vaults.credentials.update(
  credential.id,
  vault_id: vault.id,
  auth: {
    type: "mcp_oauth",
    access_token: "xoxp-new-...",
    expires_at: "2026-05-15T00:00:00Z",
    refresh: {refresh_token: "xoxe-1-new-..."}
  }
)
```

This rotation, suited to the moment after a token refresh, supplies the new access token, its expiry and the new refresh token.